The scope of `max_tokens` on the Claude API is one request. With thinking and tool use, that is narrower than an assistant turn: a tool loop counts as a single turn from the user's question until Claude's full response, and each user message carrying tool results continues it. An inventory agent that checks stock, then a supplier, and then answers sends three requests, and `max_tokens` applies to each of them separately. The parameter therefore sets no ceiling on the turn as a whole. For a turn-wide target, use a task budget.